A construction-estimating tool moves from Claude Opus 4.6 to Claude Opus 4.8. Requests that gave the model a reasoning budget now return a 400 error, and when the developer deletes the setting altogether, the model stops reasoning.

Both symptoms follow from how these models treat the `thinking` field in the Claude Messages API. Opus 4.8 and Opus 4.7 reject type `"enabled"`, the extended thinking that uses a token budget. Opus 4.6 and Sonnet 4.6 still accept it, as a deprecated option. On all four models, leaving the field out means thinking is off.

The fix is to request adaptive thinking explicitly, so that Claude decides whether and how much to think:

```json
"thinking": {"type": "adaptive"}
```

Opus 4.8, Opus 4.7, Opus 4.6, and Sonnet 4.6 all accept `"adaptive"`, and all accept `"disabled"` for no thinking.